A hotel group's nightly agent that reconciles room bookings stopped starting sessions the day after a cleanup. The developer finds its schedule paused, although nobody on the team paused it. During the cleanup, a teammate archived a vault that looked unused.

On a self-hosted Claude Managed Agents server, this is the expected response. The nightly job is a scheduled deployment, which runs an agent at set times. When something that a schedule uses is archived or missing, such as a vault, the server refuses the run and pauses the schedule.

The diagnosis starts with the server API key, which the developer uses to list the runs that have errors. Each error guides the fix for the scheduled deployment that stopped starting sessions. Once the underlying problem is resolved, the schedule still needs unpausing, and only the creator of the scheduled deployment can do that.